Tomoko leads operations at a medical staffing agency and keeps an internal list of every add-on her team uses with Claude. A recruiter has asked for one that reaches the national database of US healthcare providers, and Tomoko needs to record exactly which tools it brings.

The add-on is the NPI Registry Connector, shown in the Claude marketplace under the name "NPI Registry". It gives Claude access to the US National Provider Identifier (NPI) Registry, and its listing names three tools:

```
npi_lookup
npi_search
npi_validate
```

All three names begin with the prefix `npi_`, followed by `lookup`, `search` or `validate`. The marketplace listing gives these names under the heading "Tools" without describing their parameters, so Tomoko's entry records a count of three and the identifiers `npi_lookup`, `npi_search` and `npi_validate` exactly as written.